Owen does scripting for a school district on an aging computer. He has learned that when the step that parses his shell commands is slow, a second attempt can begin while the first is still going, and he would rather have only one at a time.

Claude Code 2.1.333 added an environment variable for that case:

```
CLAUDE_CODE_DISABLE_POWERSHELL_PARSER_OVERLAP=1
```

With the variable set to `1`, Claude Code stops a slow PowerShell parser before its retry starts, so the two don't run together. The "overlap" in the name refers to the slow parser and its retry running at once. Owen sets the variable in the environment where he starts Claude Code.